A teaching assistant's grading-report agent has a `while True` loop with two exits in mind: Claude finishes, or Claude asks for a tool. One night a response ended for some other reason, and the loop kept sending requests.

A third branch fixes that, as shown in the Claude Cookbook's Python tutorial on programmatic tool calling (PTC) of November 24, 2025. PTC lets Claude's code call tools from the code execution environment, through the Claude API's beta messages API with `advanced-tool-use-2025-11-20`. The tutorial's loop treats any `stop_reason` other than `"end_turn"` or `"tool_use"` as unexpected. It prints the reason and returns instead of looping again:

```python
else:
    print(f"\nUnexpected stop reason: {response.stop_reason}")
    elapsed_time = time.time() - start_time
    final_response = next(
        (block.text for block in response.content if isinstance(block, BetaTextBlock)),
        f"Stopped with reason: {response.stop_reason}",
    )
    return final_response, messages, total_tokens, elapsed_time, api_counter
```

The function returns the text of the first `BetaTextBlock` if the response has one. Otherwise it returns a fallback string naming the stop reason.